`always_ask` and `auto` are the two permission policies under which a subagent's tool call can require your client's approval in a Claude Managed Agents (beta) multiagent session. With `always_ask`, the call needs your permission. With `auto`, it needs your permission when the server reaches no determination about the call. A subagent is an agent that works in its own session thread, and its permission request is cross-posted to the primary thread, the session-level event stream.